A code review comment on a ski resort's snow report generator reads: "You made a second client here, so close it when you're done." The lines under review use the Anthropic Python SDK:

```python
from anthropic import Anthropic


def trace(request, call_next):
    print(request.url)
    return call_next(request)


client = Anthropic()
traced = client.with_middleware(trace)

message = traced.messages.create(
    model="claude-opus-5-6",
    max_tokens=1024,
    messages=[{"role": "user", "content": "Hello, Claude"}],
)
```

The author is right to decline the suggestion. `client.with_middleware()` adds middleware, a function that runs around each send, without changing the original client. It does so by returning a copy of the client. That copy shares the original client's HTTP client instead of owning a separate one, so `traced` must not be closed. The author uses it for the request and leaves it open, and `client` keeps serving the other Claude calls.